A long answer that runs out of tokens arrives with the stop reason `"max_tokens"`. In the beta tool runner of the Claude TypeScript SDK, you can discard it and resend the same turn with twice the allowance, stopping once your own upper limit is reached. The truncated message stays out of the history because the new value is applied through `setMessagesParams()`, which marks state as changed.

```typescript
const ceiling = 8192;

for await (const message of runner) {
  if (message.stop_reason === "max_tokens") {
    if (runner.params.max_tokens >= ceiling) break;
    const doubled = Math.min(runner.params.max_tokens * 2, ceiling);
    runner.setMessagesParams((params) => ({ ...params, max_tokens: doubled }));
  }
}
```